**My Agent Skill fills in PDF forms. Can Claude just look at the form to work out where the fields are?**

Yes. Whenever the input to an Agent Skill can be rendered as an image, have Claude analyze it visually. A Skill is a directory with a `SKILL.md` instruction file and optional scripts, so add a conversion step to those instructions:

````markdown
## Form layout analysis

1. Convert PDF to images:
   ```bash
   python scripts/pdf_to_images.py form.pdf
   ```

2. Analyze each page image to identify form fields
````

From the page images, Claude's vision capabilities pick out field locations and types, along with layout and structure. You write `pdf_to_images.py` yourself and bundle it in the Skill.